Every morning a small design studio's owner reaches for the same three apps, and he wants them in a fixed place in Claude so that he isn't hunting for them.

Pinning does this. Anthropic's November 10, 2026 update to interactive connectors, which let supporting tools open inside Claude, allows users to pin the connected tools they use most. Pinned tools can be arranged alongside the user's artifacts and are one click away in the sidebar and the + menu.

The setup has two steps. First, the owner connects each tool from Claude's directory. Then he either opens the tool from his chat or pins it to his sidebar. For his three daily apps, he pins them and arranges them next to his artifacts in the order he likes.